Priya writes a newsletter about money apps. Before she covers a finance add-on for Claude, she wants to know how much ground it covers and how its functions are organized.

For Era Context, a personal finance plugin in the Claude marketplace, the listing answers with 24 tool names. Each name starts with a prefix and a double underscore, as in `insights__get_cash_flow`, and those prefixes sort the tools into six groups. The knowledge group is the largest, with eight tools. Insights and transactions have five each, billing has three, accounts has two, and connections has one, `connections__connect_bank_account`. Priya can therefore report 24 tools across accounts, billing, connections, insights, knowledge and transactions, and her readers can tell which group a given Era Context tool belongs to from the first word of its name.